Someone who wants to read the instructions that Claude Sonnet 5 operates under on claude.ai or in the Claude apps can do so, because Anthropic makes that text public. These instructions are called the system prompt, and the version for this legacy model sits under the system prompts path of the Claude Platform release notes. The address ends in the model ID, `claude-sonnet-5`: https://platform.claude.com/docs/en/release-notes/system-prompts/claude-sonnet-5.